# Questions about creating on-brand content with Claude Cowork

**What is the "Create on-brand content" use case?**
It is a Claude Academy workflow for marketers, listed at 10 minutes and carried out in Claude Cowork. The output is blog, landing page, email and ad copy written in your brand's voice.

**Which skill does the drafting, and what can it write?**
The Marketing plugin includes `/draft-content`. Its range covers blog posts, social media, email newsletters, landing pages, press releases and case studies. Drafts come with formatting suited to each channel and with SEO recommendations. The plugin is optional for this workflow: if your admin manages plugins and it isn't available yet, you can ask Claude for the content set in a plain prompt.

**Can Claude work with the tools my team already uses?**
Connectors let Claude work directly with your systems, and you add one for each tool that you want Claude to use.

**Who decides what Claude can reach in those tools?**
You do. Permissions and access are under your control.

**How do other writers benefit from my setup?**
Once you have customized `/draft-content`, it carries your voice rules, your CTA (call-to-action) library and your standard list of assets. Share the skill with teammates, and each writer and campaign owner starts from the same brand baseline.

**What changes in review after the skill is shared?**
Since everyone's drafts come from the same voice rules, the discussion moves away from tone and toward the idea itself.